**The three Claude Cowork approval modes and their labels**

Claude Cowork's approval modes determine when Claude asks before it acts. Each has a full name in the menu and a shorter label on the picker, which sits below the message box on accounts with separate **Chat** and **Cowork** options:

| Mode in the menu | Label on the picker |
| - | - |
| Manually approve | Manual |
| Automatically approve | Auto |
| Skip all approvals | Skip |

Any mode that can't be used with the selected model is grayed out. On Team and Enterprise plans, an admin also decides which modes members get.